After an unstable afternoon for the service that vets his company's Claude uploads, Kofi, a site reliability engineer, wants to list the files that were saved without an answer from it. He plans to count every other file as vetted.

The Claude Compliance API covers the first half of that plan. On `claude_file_uploaded` activities from `GET /v1/compliance/activities`, `inference_hooks_not_checked_reason` says why a file was stored with no verdict from the Inference hooks endpoint. Its values are `"circuit_breaker_tripped"`, `"failed_open"` and `"unspecified"`.

The second half is unsafe. The field is absent when the file was checked, but absence does not prove that a check ran. It is also absent in shadow mode, when the Inference hooks rollout percentage left the file out, where no check applies to the upload, and on records from before the field existed.